**Automating triage of "unexpected tool_use_id"**

*What check should my error handler run when the Claude Messages API returns ``unexpected `tool_use_id` found in `tool_result` blocks`` on an async tools request?*

Start by searching `messages` for a `tool_use` block whose `id` equals the result's `tool_use_id`. In Python:

```python
def call_exists(messages, tool_use_id):
    return any(
        block.get("type") == "tool_use" and block.get("id") == tool_use_id
        for message in messages
        if isinstance(message["content"], list)
        for block in message["content"]
    )
```

`True` means that the call's first result was final, so the call was never async and the extra result must go. `False` leaves three possibilities: the `tool_use_id` is wrong, a message thread contains the call, or the messages that held the call were removed.